A developer who wants the Claude model billed as the best combination of speed and intelligence is looking for Claude Sonnet 5.6. The model came out on December 21, 2026, and remains available until at least December 21, 2027, which is the earliest possible retirement date rather than a fixed shutdown day. It is marked Active (latest), and Claude API requests select it with the ID `claude-sonnet-5-6`.